A person who wants Claude to grade a domain's live email authentication, examine email headers and DMARC reports, or look something up in Bird's documentation can do so with no account at all. These three capabilities belong to the Bird plugin in the Claude marketplace, and Bird says they are available even before the user has connected, for any domain in the case of the authentication grade.